An always-allow policy for the beta Managed Agents types can be produced in two ways with Claude API Go SDK v2 (API version `2026-10-21`). When the policy is a member of a union, a pointer to the empty struct does the job, as in `OfAlwaysAllow: &anthropic.BetaManagedAgentsAlwaysAllowPolicyParam{}`. The other way is a constructor, which v2 provides for any struct that contained only a one-value `Type` field:

```go
anthropic.NewBetaManagedAgentsAlwaysAllowPolicyParam()
```